To avoid signing in twice, a developer mounts her laptop's `.credentials.json` into a dev container and runs Claude Code in both places. At the end of an experiment she planned to sign out inside the container as a tidy-up step, expecting the laptop to be untouched.

That expectation is wrong on current versions. Claude Code 2.1.348, released December 15, 2026, changed signing out in a container that mounts `.credentials.json`: it also signs out the host, meaning the machine that runs the container, and erases the host's saved plugin secrets.

If she wants to stay signed in on the laptop, she should not sign out from inside that container. If she does sign out there, she will need to sign in again on the host and supply her plugins' secrets again.